**Counting entries before a bulk import: if I swap 40 named repos for one wildcard in a Claude Tag Bundle, do I free up room?**

You do, as far as the per-list cap goes. In the Claude Tag API (beta, Claude Enterprise organizations only), a Bundle has a write access list and a read-only list of repositories. When an update adds an entry, the list you add to may hold up to 1,000 distinct entries. Going over returns `400` with `repository_limit_exceeded`. An `owner/*` entry, such as `acme/*`, uses one of those 1,000 slots, so trading 40 names for it frees 39. The repository limits are enforced only when an update adds an entry, so a request that purely removes entries isn't checked against them.